A startup founder paying for his own experiments wants to watch token use climb while many agents screen product listings. So far he has timed runs with a stopwatch and checked usage afterward.

The Python Agent SDK reports these numbers live during a dynamic workflow, the Claude Code feature that executes a Claude-written orchestration script in the background. A `TaskProgressMessage` arrives every few seconds, and its `usage` dict exposes `tool_uses`, `total_tokens` and `duration_ms`. A `TaskNotificationMessage` carries `status` and `summary`.

```python
async for msg in query(prompt=prompt, options=options):
    if isinstance(msg, TaskProgressMessage):
        tools = msg.usage.get("tool_uses", 0)
        tokens = msg.usage.get("total_tokens", 0)
        seconds = msg.usage.get("duration_ms", 0) / 1000
        print(tools, tokens, seconds)
    elif isinstance(msg, TaskNotificationMessage):
        print(msg.status, msg.summary)
```

Since updates are frequent, printing only after about 8 new tool calls keeps the log short. Workflows require Claude Code v2.1.154 or later (`claude-agent-sdk` 0.2.90 and later bundle a compatible CLI).